**Fastest way to stop "bound to a different conversation" errors?**

*Production is throwing this 400 from the Claude API on Claude Sonnet 5.6. I need chats working before I look for the cause.*

Tell the API to drop the thinking blocks that fail the preserved-thinking prefix check. That control needs a beta header, `anthropic-beta: thinking-binding-controls-2026-08-01`, plus this in the request body:

```json
{
  "thinking": {
    "type": "adaptive",
    "block_binding": {
      "prefix_mismatch_behavior": "drop_block"
    }
  }
}
```

With an SDK, use the beta Messages method and pass `thinking-binding-controls-2026-08-01` as the beta. Should the error keep requesting the header, it never reached the API. Remove the thinking manually instead if you deleted a secret, personal data or injected text from the history, or if your requests turn thinking off.